A price-tracking agent built on Claude Managed Agents can't open a supplier's product page. The developer is puzzled, because the supplier's domain is in the `allowed_domains` list on the agent's `web_fetch` tool.

Two lists apply. Since October 20, 2026, `web_fetch` in Claude Managed Agents also follows the organization's web fetch domain restrictions, which admins set on the **Capabilities** page of the Claude Console. A URL must pass both the organization's list and the `allowed_domains` or `blocked_domains` list on the agent's tool. Allowing a domain on the agent doesn't override the organization.

Redirects count as well: a URL reached by a redirect must pass both lists. The developer should ask an admin whether the organization's list permits the supplier's domain, then check whether the page redirects to another domain that either list rejects.